Diego builds internal tooling for a game studio and is writing a small wrapper function that fetches a service account's workspaces. Before coding the signature, he wants to know what has to go in the URL and which headers he may pass along.

The request behind his wrapper is List Workspaces For Service Account, a beta organization endpoint of the Claude API:

```
GET /v1/organizations/service_accounts/{service_account_id}/workspaces
```

It has exactly one path parameter, `service_account_id`, a string holding the ID of the service account. Two headers are optional: `anthropic-version`, a string, and `anthropic-beta`, an array of `AnthropicBeta` values. Diego's function can therefore require the ID and treat both headers as optional arguments. Authentication is separate and mandatory: an OAuth access token with the `org:admin` scope, because the endpoint does not accept Admin API keys.